Staging for a veterinary appointment-triage helper uses Microsoft Foundry (hosted on Anthropic), while production uses Microsoft Foundry (hosted on Azure). A developer has started splitting the beta header setting into two variables, expecting the hosts to need different values for the cheaper retry after a refusal.

The split is unnecessary. Fallback credit, the Messages API beta that lets a retry on another model send the refusal's token and pay the read price for content already read from cache, has one set of header choices for Microsoft Foundry: `fallback-credit-2026-07-01`, `server-side-fallback-2026-07-01`, `fallback-credit-2026-06-01` or `server-side-fallback-2026-06-01`.

The model setting is what needs care. The Anthropic-hosted offering lists ten models for fallback credit. The Azure-hosted offering lists only Claude Opus 5.5, Claude Opus 5, Claude Sonnet 5.6 and Claude Sonnet 5.5, so staging with Claude Fable 5, for example, would not reflect what production supports.